**Troubleshooting: connection and sign-in failures in Claude Code 2.1.273**

Several error messages became more specific in Claude Code 2.1.273 (September 15, 2026). The entries below pair each symptom with what that version reported.

**An MCP server dropped out partway through a session.** When a server disconnected and automatic reconnection gave up, a new notification appeared and pointed at the `/mcp` command. If the trouble was that the server's sign-in had expired mid-session, the error said to re-authenticate, again through `/mcp`.

**A cloud session could not be created.** Where the cause was a Claude login that had expired or been revoked, the error told the user to run `/login`.

**A cloud session hit a GitHub error.** Three causes were named directly from this release: an IP allow list, a suspended app installation, and SAML single sign-on. Earlier versions gave a generic install hint in these cases.

**`/autofix-pr` failed on a pull request.** When the GitHub CLI command `gh pr view` failed, the command showed gh's own error, such as a sign-in, SAML or rate limit problem, in place of a generic exit-code line. When GitHub webhook delivery couldn't be set up for the PR, `/autofix-pr` gave the reason, for example that no GitHub account was linked, where it used to print a generic warning.

**An SSL certificate or proxy connection error appeared in the session.** The message named the error code and the thing to fix. One example was `NODE_EXTRA_CA_CERTS`, the environment variable suggested when a corporate certificate authority (CA) was not trusted.

The two sign-in commands cover different credentials: `/login` was the answer for the Claude login, and `/mcp` was the answer for an MCP server's sign-in.